An esports league reaches Claude through Claude Platform on AWS to write match recaps. Its storage engineer already has a spare Google Cloud Storage bucket and hopes to point Anthropic's safety data at it.

That pairing isn't supported. Enterprise Frontier Safeguards (EFS), in beta, writes Sealed Safety Data (encrypted prompts, responses and model reasoning) to customer-owned storage, and the allowed provider depends on where Claude is used:

| Where you use Claude | Bucket provider |
| --- | --- |
| Claude Platform (the Claude API, set up in the Claude Console) | Amazon S3 or Google Cloud Storage |
| Claude Platform on AWS | Amazon S3 |
| Claude Models on Google Cloud (Anthropic managed) | Google Cloud Storage |

The recap service therefore needs an Amazon S3 bucket. The spare bucket's provider would suit a workspace on Claude Platform or on Claude Models on Google Cloud (Anthropic managed).